**Lab exercise: watch a Claude Managed Agents turn from two terminals**

You need an existing session in Claude Managed Agents (beta), with its ID in `$SESSION_ID`. Define the common headers in both terminals:

```bash
HEADERS=(
  -H "Content-Type: application/json"
  -H "x-api-key: $ANTHROPIC_API_KEY"
  -H "anthropic-version: 2026-10-21"
  -H "anthropic-beta: managed-agents-2026-04-01"
)
```

*Terminal A* listens. Open the session's server-sent events (SSE) stream:

```bash
curl -N https://api.anthropic.com/v1/sessions/$SESSION_ID/events/stream \
  "${HEADERS[@]}"
```

*Terminal B* speaks. A prompt travels as a `user.message` event whose `content` is an array of blocks, and the event sits inside an `events` array:

```bash
curl -X POST https://api.anthropic.com/v1/sessions/$SESSION_ID/events \
  "${HEADERS[@]}" \
  -d '{
    "events": [
      {
        "type": "user.message",
        "content": [{ "type": "text", "text": "Review the auth module for security issues" }]
      }
    ]
  }'
```

*Observe terminal A.* For a simple turn, expect three events in order. `session.status_running` comes first, `agent.message` follows with the agent's text in `content` blocks, and `session.status_idle` closes the turn with `"stop_reason":{"type":"end_turn"}`. Check that `stop_reason` is an object with a `type` field.

*Compare the two lines of each event.* The name on the `event:` line is repeated as `type` in the JSON on the `data:` line:

```
event: session.status_running
data: {"type":"session.status_running","id":"sevt_...","processed_at":"..."}
```

*Try the other way of reading.* In terminal B, drop `-X POST` and the `-d` body from the earlier command:

```bash
curl https://api.anthropic.com/v1/sessions/$SESSION_ID/events \
  "${HEADERS[@]}"
```

The same path that accepted your message now returns the session's events, because the request is a GET. This is polling, the alternative to the SSE stream.